The Epiq Access plugin for Claude lets users check support issues and their status on the Epiq Access platform. Its listing on the Claude marketplace illustrates this with the question "Do I have any open tickets?" Two of the tools named in that listing refer to support tickets: `get_my_support_tickets` and `get_support_ticket_details`.